**New to Claude Managed Agents. What knobs do I get for outbound traffic once I pick the restricted network mode?**

Three, all inside the `networking` object of a cloud environment (the sandbox configuration your sessions run in) whose type is `limited`. Managed Agents is in beta. `allowed_hosts` lists the hosts the sandbox may reach. The booleans `allow_mcp_servers` and `allow_package_managers` each start as `false`, and switching one to `true` adds access on top of that list: MCP server endpoints configured on the agent for the first, public package registries and code hosts for the second. In Python:

```python
environment = client.beta.environments.create(
    name="report-builder",
    config={
        "type": "cloud",
        "networking": {
            "type": "limited",
            "allowed_hosts": ["reports.example.com"],
            "allow_mcp_servers": True,
            "allow_package_managers": False,
        },
    },
)
```